Extended thinking is the manual thinking mode on earlier Claude models, set through `budget_tokens`. Adaptive thinking works differently: the model decides how much to think, and the effort parameter steers that decision. The two terms are not interchangeable. Claude Opus 5.6, for example, uses adaptive thinking, which is always on for that model.